**Putting a business name on Claude invoices**

Lucía is an independent architect who pays for Claude Max with a card in her personal name. Her studio's bookkeeper wants the invoices addressed to the studio, and so far Lucía has attached an explanatory note to each one.

Claude offers a checkbox for this on Pro, Max, and Ultra subscriptions purchased on the web. When adding or updating a payment method in Settings > Billing, she checks the "Use a different name on invoices" box, which lets invoices carry a name other than the one tied to the payment method. For her existing card, she reaches the form by clicking "Update" next to the default payment method.

She should make the change before her next renewal. An invoice that has been paid cannot be edited, and Anthropic's internal teams cannot reissue it.